“Safety and reliability matter a lot when agents are running autonomously without human oversight,” said Andrew Lee, whose company runs agents unattended in the cloud. His team reported that Claude behaved carefully and deliberately when it was uncertain, which made it especially dependable in that setting. Lee is CEO of Tasklet, whose product then relied on Claude Sonnet 4.6 and Claude Opus 4.6.